**Can I delete the extracted release once the upgrade is done?**

*Question:* With most software I unpack, install, then throw the folder away. Same for a Docker Compose upgrade of self-hosted Claude Managed Agents? Also, our servers default to umask `077`, if that's relevant.

*Answer:* Keep the folder. The upgraded stack runs from the directory where you put the new archive, so choose a permanent location at the start. Your umask, the shell setting that limits permissions on newly created files, is relevant too: `077` is stricter than `022`, and with a stricter value the new stack doesn't start. Change it before you extract the archive:

```bash
umask 022
```